# Troubleshooting: a PreModelSwitch hook gives an unexpected result

These entries apply to `PreModelSwitch` hooks in Claude Code v2.1.251 or later, which run before a requested model switch is applied.

**The switch was refused, but the hook returned `"ask"`.** Claude Code can display that confirmation only when `/model` is used in an interactive session. Through `/config`, a `set_model` request, non-interactive mode with `-p`, or any other surface, `"ask"` counts as a refusal. The `source` field in the hook input helps locate the request. `"sdk"` points to an Agent SDK host or Remote Control, sending either `set_model` or a model change within `apply_flag_settings`. `"picker"` points to a model picker. `"command"` is broader: it includes `/model <name>`, the Model setting in `/config`, and turning on fast mode, so that value alone does not show that a prompt was possible.

**The hook returned `"allow"`, yet the switch was cancelled or the user was prompted.** Look for another PreModelSwitch hook that matched the same switch. Conflicting decisions resolve in the order `deny` > `ask` > `allow`, so an `"allow"` loses to either of the other two.

**The switch hung and then was blocked.** A hook that fails to respond before its timeout blocks the switch. For this event the default timeout is 30 seconds, so examine any slow step in the handler.

**The hook crashed and the switch went through.** An exit code other than 0 or 2, with no valid JSON output, is a non-blocking error, and Claude Code proceeds with the switch. The exception is a hook whose failure blocks it. A script meant to refuse when it cannot read its input should exit with code 2 in that case.